After a move from Claude Sonnet 5 to Claude Sonnet 5.5, an unchanged effort value yields a different amount of thinking, because the newer model's levels have their own calibration. The way to pick a setting is to test the levels again on your evals. All five are available on Claude Sonnet 5.5, and a Messages API request on the Claude API that omits `output_config.effort`, the token-spending control, runs at `high`.